The cut-over console and approvals from a phone are two features that are not built, according to the README of the Code Modernization plugin's early-access live progress pane. The cut-over console is described as a live legacy-versus-modern traffic diff with automatic fallback. The README gives one reason for both: they need an environment that the repository, anthropics/claude-plugins-official, cannot test.